If a member copies a document's text into a claude.ai message instead of uploading the document, the organization's AI security server gets no file check request for it, even with **Check files** (the Claude Enterprise beta for covered uploads) turned on. The same holds for voice text and for plain text or code files that the app reads on its own. Such content is visible only to an Inference hooks prompt check, which may catch just a portion of a long text or none of it. The setting to leave enabled is **Check prompts and tool calls**.